Lucia coordinates volunteers for a food bank. She typed `@Claude make a doc from this` under a Slack conversation about new delivery routes, and the result was not the short handout that she had pictured for the board meeting.

The fix lies in the wording of her request to Claude Tag. A prompt for an artifact, which is a generated document, page, chart or file that Claude posts or links in the thread, should name both the format and the length. Asking for "a doc" gets a guess. Asking for "a one-pager with a decision section" gets the thing she meant. Lucia can try again in the same thread:

```text
@Claude turn this thread into a one-pager with a decision section.
```

A customer reply works the same way, with a limit such as "Keep it under 150 words."